**Q: I was reading Zapier's page on how its MCP tools work and couldn't find anything about connecting accounts. What handles that?**

Two tools do, and the build-connector skill's Zapier reference in Anthropic's Small Business plugin notes that neither is documented in `docs.zapier.com/mcp/how-tools-work.md`. `list_zapier_connections` lists the owner's connected accounts for an app. `manage_zapier_connections` connects a new account, sets the app's default connection, or does both. Despite the gap in that documentation, the step of connecting an app's own account to Zapier depends on these two tools, and an app needs a default connection before any of its actions can run.